Storing tokens in Claude's prompt cache costs more than processing them normally: a write carries a premium of about 1.25×. A developer watching that spend in a multi-turn conversation should expect each request to write only a small amount, approximately the assistant's last output together with the newly added input. The per-request count of written tokens appears in the Claude API response as `usage.cache_creation_input_tokens`, and in a steady loop it is minor next to the conversation's total size.